Suppose a long report is streaming from a Claude 4.5 or earlier model over the Messages API and the connection drops near the end. The whole response does not have to be processed again. Whether the cause is a network issue, a timeout or another error, the request can continue from where it was interrupted, starting at the most recent text block. Half-received tool use or thinking blocks are not recoverable, and streams with structured outputs or strict tools need a fresh request in place of a continuation. This technique is streaming error recovery.